**Which MCP server Claude Code uses when definitions collide**

A developer might define an MCP server called `search` in user, project, or local scope while the organization supplies one with that name too. In another case, a claude.ai connector or a plugin's server might target the very URL that an organization-supplied server uses. Claude Code matches the first case by name and the second by URL, and in both it prefers the organization's definition when that definition comes from the `managedMcpServers` managed setting, available from v2.1.259.